Regression to the mean, in an eval for a Claude API application, is what happens when train cases are chosen because their baseline scores were low: on a re-run those cases "improve" by chance alone. The effect is visible in the results as a healthy gain on the train set while the held-out set stays flat. Avoid it by drawing the train/test split at random, stratified by `tags[0]`, rather than by baseline score.